**Does migrating Claude Desktop to the admin console move the session files or copy them? Some of our laptops are short on storage.**

It copies them. With automatic import on, Claude Desktop 5.11492.0 or later migrates users' work to your Enterprise Admin Console organization in the background and leaves the originals where they were. Migrated sessions therefore take up disk space a second time on the same device.

That matters for your low-storage laptops. Files attached in the Claude tab that a nearly full disk has no room for are not migrated. The version matters too, because releases before 5.11492.0 migrate fewer items.